During a credential cleanup at a game studio, someone tidies up a list of keys nobody recognized. The next morning the tool that archives the studio's Claude activity stops, logging a 401 `authentication_error` from the Claude Compliance API:

```text
API key has been deactivated.
```

That one message covers two states: the key has been disabled, or it has been deleted. The remedy depends on which happened. A key that was only disabled can be re-enabled, after which the request can be resent. A deleted key cannot be restored, so the studio must create a new key and switch the archiving tool over to it.

The developer's first step is to find out which action the cleanup took. Retrying the same request in a loop does not help in either case, whether the key is a Compliance Access Key (`sk-ant-api01-...`) or a Console Admin API key (`sk-ant-admin01-...`).